# How to get the road trip planner's setup script past a failure

The road trip planner is a Next.js chat quickstart in `anthropics/claude-quickstarts` (`managed-agents/roadtrip-planner`), built on Claude Managed Agents. Its `./agents/setup.sh` runs `ant apply`, which creates an environment, a vault, a reviewer agent and a planner agent and records their IDs in `claude-lock.json`. When setup stops, match the message to one of these steps.

1. **A 404 on `/v1/environments` or `/v1/vaults`.** Your org is not enrolled in Managed Agents. Request access, or switch to another org.

2. **A 409 on the environment.** Environment names are unique per workspace, and `quickstart-roadtrip-planner-env` already exists in yours, usually from an earlier run of the quickstart's old setup. `ant apply` can't adopt the existing one. Either change `name` in `environments/roadtrip-planner.yaml` and re-run, or archive the old environment in the Console first.

3. **A 400 naming `multiagent` while creating the planner.** The planner's `multiagent` block is a coordinator roster that names the reviewer, and your org is not enrolled in the Managed Agents update that ships coordinator rosters. Delete that block from `agents/roadtrip-planner.md` to run a single-agent copy until the org is enrolled.

4. **The text `refusing to apply`.** A resource listed in `claude-lock.json` was changed, archived, or deleted in the Console. Read the plan, which says which resource and why. The command below overwrites the edit or creates a replacement, and setup is re-run afterward:

```bash
ant apply --force agents environments vaults
./agents/setup.sh
```

Because `ant apply` writes each resource to the lockfile as soon as it exists, a run that failed partway picks up where it stopped.